Leave Tracker is a scheduled agent, with no slash command, in the `employment-legal` plugin of Anthropic's Claude for Legal. It monitors open employee leaves with FMLA (Family and Medical Leave Act), CFRA (California Family Rights Act), PFL (paid family leave) and ADA (Americans with Disabilities Act) deadlines, and it raises decision-point alerts. Like every Claude for Legal output, its alerts are drafts for attorney review and not legal advice.